**Q: I've built a few agents already, and I'm weighing whether to add Autodesk's documentation to one. What does the Autodesk Product Help plugin claim its server is actually good for?**

The plugin's listing on the Claude marketplace names three benefits of the Autodesk Product Help MCP Server. First, it supports natural language queries. Second, it accelerates onboarding. Third, and closest to your case, it "provides a reliable foundation for intelligent agents built on authoritative Autodesk product documentation." The listing presents these as results of the server's design, a secure, read-only interface through which AI tools search, navigate and retrieve Autodesk help content. All three benefits are the listing's own claims.